Olu leads a team whose sessions on Amazon Bedrock involve several specialised agents. One thread produced an odd summary, and he wants to know which agent was behind it and what instructions it had. So far he has been guessing from the writing style.

Claude's beta Managed Agents API on Amazon Bedrock answers this through List Session Threads (`GET /anthropic/v1/sessions/{session_id}/threads`). In the endpoint's example response, the thread includes an `agent` object with `id` (prefixed `agent_`), `name`, `description`, `system`, `model`, `tools`, `skills`, `mcp_servers`, `version` and `"type": "agent"`.

The example agent is named `"Researcher"`, is described as `"A focused research subagent."` and has `"version": 1`, with empty `skills` and `mcp_servers` arrays. Its `system` text reads "You are a research subagent that gathers and summarises sources for the coordinating agent." Olu reads `name`, `version` and `system` on the thread in question.